Whether interleaved thinking is available on the Claude API depends on the thinking mode. The feature allows Claude to think between tool calls, including after tool results arrive. A request that uses adaptive thinking, where Claude sets its thinking allocation dynamically, gets interleaved thinking automatically. A request that uses manual extended thinking may or may not have it, because support in that mode differs from one model to another.